**Trying the key on one team first**

At a toy manufacturer that uses Claude Enterprise, an IT developer likes gradual rollouts. Her plan is to give the design team its own encryption key this month and create another for sales later.

Claude Enterprise doesn't scope keys that way. With customer-managed encryption keys (CMEK), a key in the customer's key management service wraps the data keys that encrypt stored data, and on Claude Enterprise that key protects the whole organization. An organization can have only one key.

Her plan should therefore treat the key as one organization-wide decision covering design and sales together. Workspace-level keys belong to other products: Claude Platform, Claude Platform on AWS, and Claude Models on Google Cloud (Anthropic managed), where a key protects a workspace.